The clean-data-xls skill, from the financial-analysis plugin in anthropics/financial-services, picks its tooling by environment. Inside Excel, running as an Office Add-in, Claude is told to use Office JS directly, read cells through `range.values` and write helper-column formulas through `range.formulas`:

```js
Excel.run(async (context) => {...})
range.formulas = [["=TRIM(A2)"]]
```

The decision between overwriting in place and writing to a helper column still applies in that setting. When Claude is working on a standalone .xlsx file, the skill says to use Python with openpyxl.